**Q: In the example `plugin.json` for `code-quality`, isn't `author` just a name string and `keywords` a comma-separated string?**

Neither is a plain string. The manifest in the standard plugin example of the `plugin-structure` skill (`plugin-dev` plugin, repository `anthropics/claude-plugins-official`) makes `author` an object with `name` and `email`, and `keywords` an array of strings. Its eight fields are `name`, `version`, `description`, `author`, `homepage`, `repository`, `license` and `keywords`. Here is the sample Claude Code plugin's full manifest:

```json
{
  "name": "code-quality",
  "version": "1.0.0",
  "description": "Comprehensive code quality tools including linting, testing, and review automation",
  "author": {
    "name": "Quality Team",
    "email": "quality@example.com"
  },
  "homepage": "https://docs.example.com/plugins/code-quality",
  "repository": "https://github.com/example/code-quality-plugin",
  "license": "MIT",
  "keywords": ["code-quality", "linting", "testing", "code-review", "automation"]
}
```